Before approving engineering time, Greg, a product manager at a software company that runs sales demos over embedded Zoom meetings, wants to know what labelling each attendee would actually be good for.

The label in question is a tracking ID, a value that an application passes as `trackingId` when a user joins through the Meeting SDK Web. The reference on tracking IDs in the partner-built Zoom plugin, found in Anthropic's knowledge-work-plugins GitHub repository, lists four use cases:

- analytics and reporting
- user identification across meetings
- integration with the developer's own user database
- conversion tracking

These uses rest on what the reference says a tracking ID does, which is to identify the users who join meetings from an application. For Greg's demos, the last two are the closest fit: connecting attendees to the company's user database, and tracking conversions.